A skill in Claude Managed Agents (beta) is expertise that you attach to an agent so that it can handle domain-specific workflows. Two properties describe its form: it is filesystem-based, and it is reusable. Skills address a different question from permission policies. A permission policy controls which tool calls can run, while a skill supplies the agent with know-how for the workflows of a particular domain.